Human-like quality for at least 80% of translations is what customers of one localization platform trust they will see, on the condition that proper context is provided to its AI engine. That trust is the reason they can enter new markets faster using AI translations. The claim was made by Etgar Bonar, CMO of Lokalise, a company that uses Claude to power its AI translation engine.